**So if I switch cross-matter context on in the employment-legal plugin, every matter gets loaded all the time?**

It doesn't. Setting the `Cross-matter context:` flag to `on` in the practice-level CLAUDE.md permits reading across matters without making it automatic. Under the matter-workspace skill of the employment-legal plugin, in Anthropic's claude-for-legal repository, a skill may read files across matter folders only when you explicitly ask it to. The skill's own example of such a request is "compare our position on liability caps across the last five vendor matters". Without a request for a cross-matter view, the default is still to load only the active matter, even with the flag on.